**Our style guide is long. Should I trim it down to a couple of samples?**

*We use Claude to draft product descriptions. An older rule on our team says to keep prompts lean: short instructions and two examples at most.*

Prompt caching changes that advice. Detailed instruction sets are a good fit for it, so you can share extensive lists of instructions, procedures and examples to shape Claude's responses. Developers often include just one or two examples, but with caching you can get better performance by including 20+ diverse examples of high-quality answers.

For your case, that means the full style guide plus a varied set of strong descriptions. Put this stable material at the start of the prompt, enable caching with `cache_control`, and keep it identical between calls.